**Testing an evaluation pipeline before graders exist**

An evaluation pipeline for Claude can be run end to end before any real grader is built, provided the grading step returns some value. That confirms test cases are merged with the prompt, sent to Claude and collected properly. It measures nothing about correctness, since right and wrong answers score identically until graders replace the constant. Claude Academy's "Claude with Amazon Bedrock" course uses this technique in Python with a hardcoded placeholder score of 10 inside `run_test_case`:

```python
def run_test_case(test_case):
    output = run_prompt(test_case)
    # TODO - Grading
    score = 10
    return {"output": output, "test_case": test_case, "score": score}
```